Noor is setting up a new organization for her agency's training staff in Claude for Government. She needs people directed into it and wants an outdated instruction gone.

Both jobs are done with routing rules, which place a person who matches a condition in an organization. On the Identity and access page, Noor adds one this way:

1. Choose the match type, a step that applies to sign-in rules.
2. Pick the value, such as a verified domain or a synced directory group.
3. Choose the target organization.
4. Click **Add rule**.

The new rule lands at the bottom of the list. Rules are evaluated from top to bottom and the first match wins, so she reorders after adding if it needs a different priority. To delete the outdated rule, she clicks **Remove** next to it and confirms. Such changes can move people who are already placed.